An events-ticketing company set its support assistant to run inference in one particular geography. A developer trials another model for a single conversation and finds that the geography setting no longer holds for that run.

Claude Managed Agents keeps this pin as `inference_geo` inside the agent's `model` object. With `agent_with_overrides`, which changes an agent's configuration for one session, a `model` override replaces that object in full. An override that omits `inference_geo` clears the pin, and the session follows the workspace's default inference geo.

An `inference_geo` placed inside the override is applied. In Python, with `geo` holding the wanted value:

```python
session = client.beta.sessions.create(
    agent={
        "type": "agent_with_overrides",
        "id": agent.id,
        "model": {"id": "claude-opus-5-6", "inference_geo": geo},
    },
    environment_id=environment_id,
)
```

The overridden value is validated against the workspace's `allowed_inference_geos` when the session is created.